Help text for a camping-gear review app is being drafted. Users paste a link to a tent or stove, and Claude reads the page. The draft says, "The shop never learns that its page was opened."

That sentence should go. Claude reads those links with the web fetch tool (`web_fetch`, in `/v1/messages` requests), and a fetch involves a third party: the website's publisher. The publisher might retain request data, such as the fetched URL and request metadata, according to its own policies.

This holds even though web fetch is eligible for zero data retention (ZDR). That eligibility has conditions of its own: restrictions apply to Covered Models, and `web_fetch_20260209` and later versions are not eligible for Legacy ZDR or EFS ZDR by default. Accurate help text would say that the visited site may keep a record of the request under its own policies.